**Reaching the Support team from a Console account**

When you are working in your Claude Console account and want to raise a Claude API question with Anthropic's Support team, start in the lower left corner of the screen. Your initials appear there. After you click them, the option to choose for contacting Support is the one labeled "Get help."